A site reliability engineer's script listed Claude plugins alphabetically without trouble. After she added a per-team breakdown, the same script began returning 400.

Her request to the Claude API endpoint `GET /v1/organizations/analytics/plugins` combined `order_by=plugin_name` with `group_by[]`. The `order_by` parameter sets the sort field and supports `plugin_name` (the default), `distinct_user_count`, `install_count` and `invocation_count`. Any unsupported value returns 400.

There is a further restriction. Sending `order_by` as `plugin_name`, or sending `order` without `order_by`, returns 400 when the request also has `group_by[]` or a filter on `product`, `rbac_group_id` or `user_id`. She switches to a metric, which that restriction does not cover:

```
GET /v1/organizations/analytics/plugins?date=2026-05-20&group_by[]=rbac_group_id&order_by=invocation_count
```

If she still wants alphabetical output, her script can sort the rows after fetching them.